`allowed_hosts` cannot open a host for the web tools alone. In a Claude Managed Agents environment with `limited` networking, `web_search` and `web_fetch` need a host to match this list, but any host added for their sake is open to the session's sandbox as well. Adding `arxiv.org` so that `web_fetch` can read papers therefore gives the sandbox access to `arxiv.org` too. This is a security trade-off to weigh for each host that goes on the list.